Carts up to 35% larger and shoppers 60% more likely to complete a purchase are the two numbers Anthropic gave when it launched its blueprint for building commerce agents. The first concerns the size of the cart, and the second concerns how likely a shopper is to finish buying. Anthropic attributes both outcomes to retailers that were running shopping agents built on Claude.